# A pre-launch checklist for a self-hosted sandbox environment

Self-hosted sandboxes are a beta feature of Claude Managed Agents. The agent's tool calls run on infrastructure that you control while Anthropic keeps running the agent. An *environment worker*, a process of yours, claims sessions from a queue and executes those calls. Check these five items before you send the first session.

1. **Platform.** Confirm that you reach the Managed Agents API through the Claude API, Claude Platform on AWS, or Claude Models on Google Cloud (Anthropic managed). All three offer the feature in beta, for all models.
2. **Beta header.** Make sure that your requests carry the `managed-agents-2026-04-01` beta header. No model is exempt, because self-hosted sandboxes are in beta on every one of them.
3. **Who writes the worker.** The `ant` CLI and the Python, TypeScript, and Go SDKs ship prebuilt workers. On Claude Models on Google Cloud (Anthropic managed), plan to write your own worker instead, and have it call the Environments Work endpoints.
4. **Where the worker runs.** Any sandboxing platform can host one. If yours is Kubernetes, Anthropic's documentation directs you to its Helm chart.
5. **Provider guide.** Look for instructions from your host before you design an integration from scratch. Provider-published guides exist for AWS Lambda MicroVMs, Cloudflare, Fly.io, GKE Agent Sandbox, and Vercel, among others.

Once the worker is up, create a session that targets the environment. A session created while no worker is connected stays queued rather than failing, so a session that never starts is a reason to check the worker's connection.